Reviewing logs from a sheet-music arranging assistant, a developer notices that guidance from the consulted model comes back readable in some setups and as an encrypted value in others. A ticket proposes separate caching logic for each case.

The ticket can be closed. With the advisor tool (beta, header `advisor-tool-2026-03-01`), an executor model receives guidance from an advisor model in an `advisor_tool_result` block, and the client may see that result as `text` or as `encrypted_content`. The difference affects only what the client receives. The executor's own prompt holds the plaintext advice in both cases, which makes executor-side prompt caching identical for the two variants.

One code path is enough: in a later request, place a `cache_control` breakpoint after the `advisor_tool_result` block, as with any other content block, and it hits whichever form was returned.